**Weekly channel report without rebuilding it each time**

*Every Monday I ask Claude for the same channel readout from scratch. Any way to stop repeating myself?*

There are two ways. You can save the report as a skill, which is a set of steps written down for Claude so it follows the same process each time. Or you can run the report on a schedule, so it is ready on time. Both suit recurring marketing work such as a weekly channel readout or a monthly campaign report. If you choose a schedule, open the scheduled task after creating it and check its approval mode, because a new one may be set to act without asking you.